**Q: Is there a shortcut for upgrading code to a newer Claude Opus, or is it all manual edits? We use Microsoft Foundry.**

Claude Code can do the migration for you. Give it this prompt:

```text
/claude-api migrate this project to the latest Claude Opus model
```

Some Foundry details still need your attention. The `model` value in a Foundry request is a deployment name, so the newer model needs a deployment, and a custom deployment name has to be used in place of the model ID. Look at hosting too: Claude Opus 5.6 is Hosted on Anthropic only and, as a Covered Model, requires 30-day data retention unless you qualify for zero data retention. Claude Opus 5.5 is available hosted on either Azure or Anthropic.